**Q: I noticed a providers folder in the Claude for Financial Advisors plugin. Am I right that alts-brief makes Claude follow it even when it reads a platform itself instead of through a subagent?**

Yes. For a read finished inline, Anthropic's alts-brief skill tells Claude to list this directory before its first call:

```
${CLAUDE_PLUGIN_ROOT}/providers/
```

If it holds a folder named for that platform, Claude reads every file in the folder and follows it for the whole read. Where the provider file differs from the skill's own rules on how to word a question, how many calls a conversation takes, or a reply an answer needs, the provider file wins. It never changes which household is read.